A recipe app swaps its model ID from Claude Haiku 4.5 to `claude-haiku-5-5`, and requests begin failing with 400 errors. The old code sets a randomness value, fixes a reasoning budget, and starts Claude's reply with an opening brace to nudge it toward JSON.

Each of those habits can return a 400 error on Claude Haiku 5.5. The items to look for are:

- manual extended thinking, set with `budget_tokens`
- the sampling parameters `temperature`, `top_p`, and `top_k`
- assistant message prefill, meaning text supplied as the start of Claude's reply

The developer should take these out of requests to Claude Haiku 5.5, which has adaptive thinking on by default along with the effort parameter.

Multi-turn chats have another trap. A request that sends thinking blocks back after a change to `system`, `tools`, or earlier turns can also return a 400 error on Claude Haiku 5.5.